**Q: Who sets up project tags in Claude Enterprise? Admin-only?**

Only partly. Project tags, the Claude Enterprise beta announced on November 6, 2026, for grouping project spend by codes such as charge codes, split the setup between two roles. An Owner creates the tag itself, and does so in Organization settings. After that, anyone who can edit a project sets the tag's value for that project. For example, an Owner might create a tag named cost_code, and a person with edit access to a project would then fill in the code that applies to it. The Owner therefore doesn't have to assign each project's value personally.